# Code review: fetching an eligibility list version on Claude Platform on AWS

A teammate submitted a script that calls Get Eligibility List, a beta endpoint that only platforms approved by Anthropic for this can call. It reads one version of an eligibility list, meaning the organizations that Anthropic has determined meet the definition in one of its policies. The request under review is this one:

```bash
curl https://aws-external-anthropic.$AWS_REGION.api.aws/v1/user_profiles/eligibility_lists/$ELIGIBILITY_LIST_ID \
    -H 'anthropic-version: 2026-10-21' \
    -H 'anthropic-beta: platform-efs-attestation-2026-11-05' \
    --aws-sigv4 "aws:amz:$AWS_REGION:aws-external-anthropic" \
    --user "$AWS_ACCESS_KEY_ID:$AWS_SECRET_ACCESS_KEY" \
    -H "x-amz-security-token: $AWS_SESSION_TOKEN" \
    -H "anthropic-workspace-id: $ANTHROPIC_AWS_WORKSPACE_ID"
```

**The request is correct.** `$AWS_REGION` appears in both the host name and the `--aws-sigv4` string. The access key and secret key go to `--user`, separated by a colon. The session token is sent in `x-amz-security-token` and the workspace in `anthropic-workspace-id`, beside the version and beta headers.

**Error handling is missing.** The script prints whatever comes back. Please read `error.details.error_code` from the body when the call fails. A 404 can carry `eligibility_list_not_found`, and a 503 can carry `authorization_check_unavailable`. Add a default branch too, because the endpoint can also return the general HTTP errors.

**Say what success looks like.** A comment would help the next reader. Status 200 returns a `BetaEligibilityList` object. In the example response, its fields are `id` (an `elst_...` value), `created_at` (a timestamp like `"2026-11-20T17:00:00Z"`), `file`, `policy` (such as `"efs_edc_20261119"`) and `type`, which is `"eligibility_list"`. Logging `id` and `policy` would show which version the script read.